Eligibility criteria, study design, outcomes and contact information for one particular clinical trial can be retrieved once that trial's identifier is known. The identifier is passed as `nct_id`, with a value like "NCT04267848". The tool that returns these details is `get_trial_details`, provided by the clinical trials MCP server that the clinical-trial-protocol-skill in Anthropic's Life Sciences Marketplace for Claude Code depends on.